`awscli.amazonaws.com`, `ip-ranges.amazonaws.com`, and `checkip.amazonaws.com` are public AWS pages that take no AWS credential, and Claude Tag's Agent Proxy can't sign requests to them. Those requests fail when a federated AWS connection's **Allowed hosts** cover the pages, as `*.amazonaws.com` does, and the reason text can say that the hostname has no region. To fix it, narrow **Allowed hosts** in the **Edit connection** dialog to the service hosts Claude needs. If Claude then says that the page's host isn't allowed, add it as an allowed domain.